**Effort levels in Claude Code**

An effort level in Claude Code controls adaptive reasoning, in which the model decides whether and how much to think on each step. Every level is a trade between tokens spent and capability gained. The default level suits most coding tasks, so change it only when you want a different balance. Level names are calibrated separately for each model, which means `high` on Opus 4.6 and `high` on Opus 4.7 do not stand for the same underlying value.